**Our parent organization isn't enrolled in Centralized Management. How many Claude admin keys do I need to cover four organizations under it?**

Plan on one in each organization, so at least four. A new key that works across every organization under a parent organization has two requirements: the parent must be enrolled in Centralized Management, and it must include a Claude Enterprise organization. If either is missing, you create a key in each organization, and a key created in claude.ai serves only the organization where it was made.

One exception concerns keys you already hold. An existing key from claude.ai or the Claude Console that works across all organizations keeps that access.